DestVI, veloVI and sysVI are the last three entries in the model selection guide of the scvi-tools skill in Anthropic's Bio-Research plugin. According to the guide, DestVI performs cell type deconvolution on spatial data that is paired with an scRNA (single-cell RNA) reference. The guide lists veloVI for RNA velocity, with transcriptional dynamics as its primary use case. It lists sysVI for cross-technology data, where the model performs system-level batch correction.